**Q: What's Digital Gateway Powered by Claude?**

Digital Gateway is the platform that KPMG's tax business runs on, and KPMG sees it as a market-leading platform for how it delivers services. After Claude, Anthropic's AI, was integrated into the platform, KPMG introduced Digital Gateway Powered by Claude. Todd Lohr, KPMG US Vice Chair and Head of Client Technology & Innovation, described it in an interview Anthropic published on November 23, 2026. In his words, it is "bringing frontier AI directly into how we work and deliver for clients with greater intelligence, speed, and scale."